**A user's chat on Claude Opus 5.6 got a 400 about a thinking block after we changed `tools`. How do I let them keep talking?**

That's a failed prefix check: content before the block changed after Claude produced it. Send `"drop_block"` on that conversation's later requests. The API then drops the invalid blocks and the request succeeds. In Python, with `history` as the conversation's messages:

```python
response = client.beta.messages.create(
    model="claude-opus-5-6",
    max_tokens=16000,
    thinking={
        "type": "adaptive",
        "block_binding": {"prefix_mismatch_behavior": "drop_block"},
    },
    messages=history,
    betas=["thinking-binding-controls-2026-08-01"],
)
```

This beta setting acts only on the request that carries it, so keep sending it for that chat. Dropped blocks aren't billed, yet dropping thinking can cost more. Use it to recover an affected conversation, and don't apply it to all conversations to hide errors.